# Decision guide: the speed-ups in Claude Code 2.1.327 and what each one costs

Claude Code 2.1.327 (November 17, 2026) shipped four speed improvements that each came with a side effect. Use the table to see which ones concern you.

| Speed-up | Applies when | Side effect |
|---|---|---|
| First Bash command of a session | Head start is not disabled | Shell start-up files may run before approval, even if the command is refused |
| Windows start-up | No Git Bash and no `pwsh` on PATH | System32's `powershell.exe` wins over one earlier on PATH |
| @-mention file search | VS Code extension, large workspace, `rg` on `PATH` | Ranking much as in the terminal, less tolerance for typos |
| Several edits in a row | VS Code extension | A problem may be reported with a later edit |

**Do your shell start-up files do something that should wait for approval?** Set `CLAUDE_CODE_DISABLE_SHELL_HEAD_START=1` to turn the early run off. Otherwise keep the faster first command.

**Did you place your own `powershell.exe` early on PATH?** On a Windows machine lacking both Git Bash and `pwsh`, Claude Code checks PowerShell's standard install locations at once, so PATH order no longer puts your copy ahead of the System32 one.

**Is file search slow when you @-mention files in VS Code?** Make `rg` available on your `PATH`, and spell names accurately.

**Are you tracing a problem to an edit?** Queued edits share a single wait for new problems, so review the earlier edits in the run, not only the one that carries the report.